**Questions developers ask about Claude Code cloud sessions and self-hosting**

*What counts as a cloud session?*
Any Claude Code session that runs somewhere other than your own machine. You can begin one on claude.ai, in the mobile or desktop app, through a cloud scheduled task, or from the terminal:

```bash
claude --cloud
```

*Which cloud sessions can run on my company's hosts?*
That requires a self-hosted environment, a public beta for Team and Enterprise organizations that is off by default and executes cloud sessions inside the organization's network. It accepts sessions from claude.ai/code, the mobile and desktop apps, cloud scheduled tasks, Claude Tag, and the terminal through `claude --cloud` or an `--environment` dispatch. Claude Security and Code Review sessions aren't routed to self-hosted environments yet.

*Our whole team runs Claude Code locally. Is there anything to set up?*
No. A team that uses Claude Code only on developers' own machines has no self-hosted environment configuration to do.

*I'm on Max and want to steer Claude Code on my always-on desktop from my phone. Is this the feature?*
Use Remote Control for that. It lets you run Claude Code on your own always-on machine and drive it from other devices, and it is also available on Pro, Max, and Ultra plans.

*What is the self-hosted Agent Proxy that our admins mention?*
It is a proxy, run in your organization's network, that adds saved credentials to the requests sessions make. It is recommended rather than required, and the default choice is to use one unless its limits rule it out. The proxy needs Claude Tag, is in public beta, and sends request details to Anthropic.